**`DELETE /v1/messages/batches/{message_batch_id}`**

This Claude API endpoint deletes a Message Batch. It uses the HTTP DELETE method and has one path parameter, `message_batch_id`, a string that holds the ID of the batch to remove. For a batch whose ID is `msgbatch_013Zva2CMHLNnXjNJJKqJ2EF`, the request line is:

```
DELETE /v1/messages/batches/msgbatch_013Zva2CMHLNnXjNJJKqJ2EF
```

The endpoint deletes only batches that have finished processing. A batch that is still in progress has to be canceled before this request can remove it.